**Computer use: the role of screenshots**

Computer use, a beta feature for commercial customers on the Anthropic API, collects screenshots from the computer's display when a user prompts it. Claude uses those screenshots for two purposes: to interpret the interface and to interact with it. The interaction takes the forms that the feature supports, namely moving a cursor, clicking, and inputting text.